**Q: If a Claude Code background session is still running and I resume it from my shell with a prompt, what happens? I assume `-p` keeps it non-interactive.**

That assumption doesn't hold here. From v2.1.285, `claude --resume <session>` on a still-running background session runs `claude attach` in the same terminal instead of loading the transcript. A command-line prompt goes to the session as its next turn first:

```bash
claude --resume <session> "check the tests too"
```

Claude Code prints `Sent your prompt to the background session (<id>); opening it…` and then attaches. `claude -p --resume <session> "prompt"` typed at a terminal does the same, so `-p` doesn't keep that run non-interactive. Exceptions include piped or redirected input or output, flags such as `--model`, and prompts starting with `/` or `!`.